A Transcript, in Enterprise Frontier Safeguards (beta), is a readable JSON copy of one message, made up of your prompt and Claude's response. It belongs to a Safety Case, which is Anthropic's request that your team investigate a set of messages. The Safety Case file gives the Transcript's location in `object_key`. The object has these fields: `id` (the message ID), `request` and `response` (both in the Messages API's format, with `response` allowed to be `null`), `request_time`, `organization_uuid`, `workspace_uuid`, `source`, and `schema_version`.